**Prompt caching applied to search results**

Prompt caching in the Claude API extends to `search_result` blocks, the content blocks that carry your own citable text. Marking such a block with `cache_control` caches it for reuse across requests, and repeated requests then cost less and return sooner. The usual caching conditions remain in force, among them the minimum cacheable lengths. The field added to the block is:

```json
"cache_control": { "type": "ephemeral" }
```